`invalid_tool_input` is the Claude API web fetch tool's error code for input it can't accept, such as a malformed URL or one whose scheme is neither HTTP nor HTTPS. Length is reported separately: an address longer than the 250-character maximum yields `url_too_long`. Both codes concern how the URL is written, and each appears as the `error_code` value in a `web_fetch_tool_result_error` object within the `web_fetch_tool_result` block.